A newsroom's research assistant puts every interrupted Claude turn in an editor's inbox, where items usually wait half an hour for approval. Most continue fine afterwards, but one kind is always stale by then. The team also sometimes routes the continuation through a second cloud provider.

Those turns hold an `available_on_other_model` token, which Resumable Messages (beta, header `resumption-2026-10-08`) limits more tightly than an ordinary resumption token. An ordinary token lives 24 hours after the response that returned it; this one expires after 5 minutes. Both are usable only by the organization and workspace that received them, and the `available_on_other_model` token is bound to the platform as well.

The assistant should use these tokens within the 5 minutes, outside the approval inbox, and send the request to the platform that issued the token.